# A conversation about giving a running Claude agent a new tool

**Priya:** Our research agent needs an extra tool halfway through long sessions. I was going to append it to `tools`. That breaks the prompt cache, so I would wait for a good moment.

**Marek:** Which moment?

**Priya:** Right after a compaction, when the session stops carrying its whole history. The first request after it, specifically. The request that triggers compaction still contains the full conversation, so a cache-invalidating change there writes all of it to the cache again.

**Marek:** The measurements agree. Anthropic ran triage sessions that went from low to default effort and added one tool. They cost $0.75 USD with the changes just after compaction, $0.92 USD on the triggering request and $0.95 USD mid-session, and accuracy stayed within run-to-run noise. But that was an earlier Claude model, one that doesn't run the prefix check.

**Priya:** And on a model that does run it?

**Marek:** A request that edits the system prompt or `tools` can come back with a 400 error. Timing does not rescue it. In a separate Anthropic test on Claude Opus 5.5 and Claude Fable 5.2, requests with such edits that also sent earlier thinking blocks back were rejected even as the first request after a compaction at a token threshold.

**Priya:** We run Claude Opus 5.5. How do we add the tool?

**Marek:** In `messages`, where the platform supports it. The add, remove, or turn off tools feature lets you introduce a tool in a message while the `tools` parameter stays as it was. It is in beta.

**Priya:** Then the post-compaction slot is for the other cache-invalidating changes we can't avoid, and the tool goes in a message.